**`anthropic_version` in an `ant` request body on stdin**

`anthropic_version` is the body field that lets the `ant` CLI call older Claude models on Amazon Bedrock. Left to its default, `ant` sends API version `2026-10-21`. Claude models numbered 4.6 or lower, such as Claude Opus 4.6 and Claude Haiku 4.5, don't support that version on Bedrock. For them, supply the request body on stdin and include this field in it:

```json
"anthropic_version": "bedrock-2023-05-31"
```